**Q: For a scheduled key swap on self-hosted Claude Managed Agents, can I switch the servers to the new agent identity key and update the published keys afterward?**

That order is backward. Receivers, the MCP servers and gateways that verify agent tokens, check each token against the public keys you publish. For a planned change:

1. Publish the new key.
2. Wait until every receiver has it.
3. Have your servers begin signing with it.
4. Keep the old key published until the tokens it signed expire. The `published_key_files` setting is the one to look at for this.

This overlap applies to planned changes only. After a leak, you immediately publish a key set that holds only a new key.